Wei is reviewing a junior colleague's escalation button, which finishes its work and returns nothing. The calling code cannot tell whether it worked, how severe the problem was or which customer wrote in.

They are building on the email-agent demo in `anthropics/claude-agent-sdk-demos`, where a one-click action's TypeScript handler resolves to an `ActionResult`. The `forward_bugs_to_engineering` example in the Actions Specification (v2) shows what a successful one contains:

```typescript
return {
  success: true,
  message: `Bug report forwarded to engineering team with ${priority} priority`,
  data: {
    priority,
    affectedFeature,
    originalSender: email.from_address
  }
};
```

The `success` flag states the outcome, and `message` is a readable sentence that names the priority. The `data` object carries structured values: two input parameters, plus `originalSender`, taken from the fetched email's `from_address`. Wei can point the colleague to this as the ending that the handler lacks.